**Q: We've run Claude Fable 5.2 for weeks with no beta headers and have never seen a report of dropped reasoning. Can I tell my team we're clean?**

Not on that evidence. Preserved thinking ties each replayed `thinking` block to the conversation that produced it, and the Messages API reports drops in the response field `input_transformations`. That field exists only when the request carries the beta header `anthropic-beta: thinking-binding-controls-2026-08-01`. Without the header the field is left out entirely and drops are silent, so your logs could never have shown one.

Add the header, then look at the value. An empty array is the positive confirmation that nothing was dropped and nothing failed:

```json
"input_transformations": []
```

A missing field proves nothing, while `[]` means that response was clean.